`PreSkillShellCommand` (Claude Code v2.1.332 or later) does not catch every command that originates in a skill. In auto mode, an injected command, meaning a shell command that runs as a skill loads, is skipped during loading if it would otherwise need approval. Claude can then run it later as an ordinary tool call, and that call fires `PreToolUse` only. Register the same script on both events:

```json
{
  "hooks": {
    "PreToolUse": [
      {
        "matcher": "Bash|PowerShell",
        "hooks": [
          { "type": "command", "command": "${CLAUDE_PROJECT_DIR}/.claude/hooks/block-rm.sh", "args": [], "onFailure": "block" }
        ]
      }
    ],
    "PreSkillShellCommand": [
      {
        "matcher": "Bash|PowerShell",
        "hooks": [
          { "type": "command", "command": "${CLAUDE_PROJECT_DIR}/.claude/hooks/block-rm.sh", "args": [], "onFailure": "block" }
        ]
      }
    ]
  }
}
```